**`attested_by` (Compliance API security posture)**

`attested_by` identifies the person who made an attestation on a security control in the Claude Compliance API security posture response. It has two fields: `type`, always `user_actor`, and `user_id`, which begins with `user_`.

```json
"attested_by": {
  "type": "user_actor",
  "user_id": "user_01WxYzAbCdEfGhJkMnPqRsTu"
}
```

The field is `null` in three cases: the Compliance Access Key holds neither `read:compliance_user_data` nor `read:org_audit`, the person's account is deleted or being deleted, or the endpoint does not return who attested for that organization.